The Zoom Video SDK UI Toolkit, a pre-built, low-code video chat interface powered by Zoom Video SDK, has two live demos on videosdk.dev. The demo with SharedArrayBuffer is at https://videosdk.dev/uitoolkit/. The demo without SharedArrayBuffer is at https://videosdk.dev/uitoolkit-no-sab/. Both links are given in the toolkit reference of the partner-built Zoom plugin for Claude.